Working over SSH on a remote machine with no browser, a developer for a food-truck ordering bot needs the long identifier of the company's Claude organization. Terraform can't proceed on the Claude API without it.

The value is the organization UUID, which the beta Anthropic Terraform provider requires as `organization_id` on the Claude API. The Anthropic CLI, `ant`, shows it after a login:

```bash
ant auth status
```

If nobody has logged in with the CLI on that machine, the same UUID can be read from the Organization settings page of the Claude Console on any computer with a browser. Only the provider block sets `organization_id`, so the developer declares a Terraform variable with that name, references it as `var.organization_id`, and supplies the UUID through the `TF_VAR_organization_id` environment variable.